**Filtering, ranking and sorting resources in an MCP client**

A Model Context Protocol (MCP) client may want to show only the resources meant for a certain audience, choose which ones to put into a model's context, or order them by how recently they changed. Optional hints can support each of these tasks: `audience` for filtering, `priority` for ranking, and `lastModified` for showing modification times or sorting by recency. The hints can be attached to resources, to resource templates and to content blocks. Specification version 2026-07-28 names them annotations.